**I've got two IDs in my notes, one starting with `svac_` and one with `fdrl_`. Which goes in the URL when I fetch a federation rule?**

Use the `fdrl_` one. Federation rule IDs in the Claude API begin with the prefix `fdrl_`, as in `fdrl_01SDCCSbTxrXDpWc1phhtcfK`. A value starting with `svac_` is the form that a `service_account_id` takes in a rule's `target`, so it identifies a service account and not the rule.

The beta Get Federation Rule endpoint takes the rule's ID as a string path parameter named `federation_rule_id`:

```
GET /v1/organizations/federation_rules/fdrl_01SDCCSbTxrXDpWc1phhtcfK
```

Authenticate the call with an OAuth access token that has the `org:admin` scope, since Admin API keys are not accepted.